`getZRLocationSettings` and `updateZRLocationSettings` are the Zoom Rooms API operations for a location's settings. They share the path `/rooms/locations/{locationId}/settings`: the first reads the settings with `GET`, and the second updates them with `PATCH`.

```
GET   https://api.zoom.us/v2/rooms/locations/{locationId}/settings
PATCH https://api.zoom.us/v2/rooms/locations/{locationId}/settings
```

Both are listed under the Zoom Rooms Location tag in the Zoom plugin's `rooms.md` file in anthropics/knowledge-work-plugins.